An Owner of a Claude Enterprise organization at a logistics firm hears from a friend at another company that Claude Cowork can now browse without any extension. He opens Organization settings, looks for the switch, and finds nothing.

The feature is the Cowork built-in browser, and its absence has an ordinary explanation. It rolls out gradually, so the Built-in browser setting may not appear in Organization settings until the rollout reaches his organization. These browser controls exist on Team and Enterprise plans.

Once it arrives and is turned on, the built-in browser works in the Claude Desktop app on macOS, Windows, and Linux, with Linux in beta. Staff who use Cowork on web or mobile can use it too, provided the desktop app is online.